**`"drop_block"` leaves your stored history as it was**

`"drop_block"` is an option after your code trims or summarizes turns on Claude models with preserved thinking, but it does not purge content. The `thinking` and `redacted_thinking` blocks remain in the history your application stores. Any of them can repeat a secret, personal data, or injected text you removed elsewhere, and their contents can't be read or edited. For that kind of cleanup on the Claude API, delete the blocks yourself. The conversation then continues without the reasoning they held.